**Worked Example: Planning a Research Assistant Agent**

Suppose a financial institution wants an internal research assistant built on Claude and AWS, and plans it using Anthropic's financial services guide to building autonomous AI agents.

**Duration.** The guide lists a research assistant as a low-risk internal agent, so the plan allows 4-5 months.

**Sponsors.** Following the guide, the project lead partners with 2-3 senior users willing to champion the pilot. The guide rates their feedback and credibility above perfect technology.

**Technical staffing.** The guide's suggested core technical team, in full-time equivalents (FTE), is:

- 1-2 AI/ML engineers with LLM experience, Python and some financial markets knowledge
- 1 cloud engineer who is AWS certified
- 1-2 integration developers experienced in capital markets systems, the FIX protocol and REST APIs
- 1 platform engineer with a background in DevSecOps and financial services compliance

Taking the low end of each range gives 1 + 1 + 1 + 1 = 4 FTE. The high end gives 2 + 1 + 2 + 1 = 6 FTE. Business stakeholders and risk and compliance roles are counted separately from this core team.

**After the pilot.** In Phase 2, strategic expansion, the guide recommends progressing from single agents to teams of agents, and its example is research agents feeding portfolio construction agents. The institution would begin with a simple workflow, since the guide advises simple workflows before complex orchestration. It would also note that the guide places portfolio management in the high-risk trading or advisory category, with a timeline of 9-12 months.